An environment ID that the organization can't use does not undo a Slack channel's setup in the Claude Tag API. The channel stays set up with nothing stored, so the remedy is a corrected environment setting, sent through a change to the channel's settings or through another setup request. This beta API, offered to Claude Enterprise organizations only, reports the case with status `404`, the message `settings.environment_id: names no environment the organization can use`, and the code `slack_channel_set_up_environment_not_found`.